**Lookup table: web tool error strings in self-hosted Claude Managed Agents**

A self-hosted Claude Managed Agents server has its own `web_tools` settings, which decide whether agents may use tools such as `web_search` and `web_fetch` and what they may read. Match the text that you see against this table.

| Text in the error | When it appears | Remedy |
|---|---|---|
| `400` ending in a phrase such as `web_search is turned off` | Saving the agent, or starting a session with it | Turn on web tools on the server, or set `"enabled": false` in the agent's entry for that tool |
| `400` naming a domain that isn't allowed | Same two moments | Update the agent to stay within the server's limits on what agents can read |
| `400` naming a maximum content size | Same two moments | Update the agent to stay within those limits |
| `url_not_in_prior_context` | As the tool's error on a `web_fetch` call | Have the client send the URL in a user message |

The three `400` rows share a root cause: the agent's definition and the server's `web_tools` settings disagree. Both the save and the session start keep returning `400` until they match, and you can close the gap by editing either the agent or the settings. Read the message to its end, because the cause is stated last.

The fourth row is about a single address. `web_fetch` retrieves only URLs that come from certain sources, and placing the URL in a user message is the way to supply it. Should the fetch fail even then, find out whether the page redirects to another site. When it does, send the final URL rather than the one that you started with.